**Q: Our deal just wrapped up and I'd like to tidy my matter list, but I'm nervous about losing the record. Closing a matter in the corporate-legal plugin keeps the files, doesn't it?**

Yes. In Anthropic's claude-for-legal repository, the corporate-legal `matter-workspace` skill treats closing as archiving and says never to delete. For a matter whose slug, or short name, is `acme-msa-2026`, the command is:

```
/corporate-legal:matter-workspace close acme-msa-2026
```

The matter's folder moves from `matters/<slug>/` to `matters/_archived/<slug>/`, and the close date is logged in its `history.md`. A closed matter is no longer active, but it stays readable for retention and conflicts purposes.